**Creating, reading and updating a session from Go**

Creating a Managed Agents session is a POST to /v1/sessions. Once a session has an ID, /v1/sessions/{session_id} answers GET to read it and POST to update it. One Go type, `*anthropic.BetaManagedAgentsSession`, comes back from each of the three requests, so a single variable can hold every result. The matching beta methods in the Anthropic Go SDK are `client.Beta.Sessions.New`, `client.Beta.Sessions.Get` and `client.Beta.Sessions.Update`.

```go
// newParams is an anthropic.BetaSessionNewParams
session, err := client.Beta.Sessions.New(ctx, newParams)

// query is an anthropic.BetaSessionGetParams
session, err = client.Beta.Sessions.Get(ctx, sessionID, query)

// updateParams is an anthropic.BetaSessionUpdateParams
session, err = client.Beta.Sessions.Update(ctx, sessionID, updateParams)
```